**Teammates that stop after an error**

Teammates in a Claude Code agent team (experimental) are independent Claude Code instances coordinated by a lead session, and they may stop after encountering errors. Begin by reading the teammate's output. With in-process mode, select the teammate in the agent panel below the prompt input and press Enter. With split-pane mode, switch to that teammate's pane. After that you have two options: give the teammate additional instructions directly, or spawn a replacement teammate to continue the work.